faceless-video is one of the four skills in the Krea plugin for Claude. It creates finished videos that have multiple scenes, are led by a narrator, and are faceless. The formats its description lists are explainers, documentaries, educational stories, myth or fairy-tale retellings, kids stories, and narrated picture stories. The same description warns against using it for a single clip.